**The `*` wildcard inside a WebFetch `domain:` rule (Claude Code)**

In a Claude Code WebFetch permission rule, `*` has a limited reach unless it is a leading `*.` or a bare `*`. In every other position it matches only the text between two dots. Take this rule:

```text
WebFetch(domain:example.*)
```

It matches `example.org`, where `*` becomes `org`. It doesn't match `example.evil.com`, because `*` would have to become `evil.com` and cross a dot. Wildcards in these rules require Claude Code v2.1.172 or later to match fetches.